A forum-moderation tool in PHP needed its Claude key delivered in `X-Api-Key` for a metering gateway, so the developer put it in the client's `extraHeaders`. Ordinary calls carry the header, yet calls under `$client->beta` that need a beta header lose it.

A request that has its own `extraHeaders` replaces the client's, and every `$client->beta` endpoint that needs a beta header has them. That makes client-level `extraHeaders` the wrong tool. In the Anthropic PHP SDK for Claude API version `2026-10-21`, which sends `apiKey` as `Authorization: Bearer <key>`, use a middleware, a function that edits the request before passing it on:

```php
use Anthropic\Client;
use Psr\Http\Message\RequestInterface;
use Psr\Http\Message\ResponseInterface;

$sendXApiKey = fn (RequestInterface $request, callable $next): ResponseInterface => $next(
    $request->withoutHeader('Authorization')->withHeader('X-Api-Key', $apiKey)
);

$client = new Client(apiKey: $apiKey, requestOptions: ['middleware' => [$sendXApiKey]]);
```

It removes `Authorization` and sets `X-Api-Key`.